**The `permission_mode.accept_all_edits` slug**

`permission_mode.accept_all_edits`, listed in the `disabled_features` key of the Claude for M365 add-ins, keeps users in the "Ask before edits" mode. "Accept all edits" and "Skip all permissions" can't be turned on, and users already in either mode go back to "Ask before edits". The add-in keeps the mode saved on the device, and that mode applies again for a user or file the setting does not cover, or after the slug is removed. Connector "Always allow" choices and Outlook's "Always allow mailbox search" are unaffected.